Before adding a new weekly digest, Mei, an operations coordinator, wants to see what Claude already posts on a timer in the marketing team's Slack channel. She would rather check from the channel she is working in. Her first try, with the channel name typed out by hand, isn't accepted.

Claude Tag's `!scheduled` command lists routines, the standing jobs Claude runs on a schedule. Sent alone, it covers the current channel. To see another channel's routines, Mei adds that channel's mention or its ID:

```text
@Claude !scheduled #other-channel
```

Her first attempt failed because a typed name on its own isn't accepted. She needs to pick the channel from Slack's autocomplete so that it lands in the message as a real mention. The channel ID is the alternative to a mention.